**How do I preview what Claude Code settings a particular person will end up with before we flip our Enterprise org over to per-group configs, and where do I start?**

Use the Check effective settings tool. Before an Enterprise organization switches to group-based Claude Code configurations, which give each group of members its own server-managed settings, this tool shows what a given member would receive. That is useful because a member gets the whole configuration of their highest-ranked group, with no merging across groups. Setup begins in Claude Code managed settings, and Anthropic also points admins to its explanation of how group settings work.